The starting number for a Claude Science funnel is how many users are entitled to a Claude Science seat. Get Activity Summaries (`GET /v1/organizations/analytics/summaries` in the Claude API, for Claude Enterprise organizations with a `read:analytics` key) takes this count of per-seat RBAC (role-based access control) entitlements at the daily snapshot, independently of the org-level Claude Science toggle. The field is `science_entitled_user_count`, which is present when the per-product breakdown is enabled and null when the response is scoped to an RBAC group.